Before writing any integration code, a product designer at a language-exchange startup wants to try out an agent that suggests conversation topics. She would like to adjust its setup by clicking through a screen, run a trial, and then look at what the trial actually did and consumed.

The Claude Console has a visual aid for each half of that wish, both for Claude Managed Agents. The Console agent builder is an interface for creating, configuring and testing agents, so she can assemble the topic-suggesting agent and try it there.

For the look back, she turns to the session viewer, also in the Claude Console. Along with per-session usage totals, it shows what an agent did and what it used in the session she wants to examine.